`/wasted-product-spend` is a command included in Windsor.ai for Shopping Feeds, a plugin in the Claude marketplace. It finds products that spend without converting in Google Ads, Microsoft Ads and Meta Ads catalog ads. The command also offers fixes, and those fixes run only after the user has approved them.

```
/wasted-product-spend
```